Claude Code for GitLab CI/CD, which is currently in beta, is secure by default. The integration runs in the team's own GitLab runners, the machines that execute pipeline jobs. Its work also falls under the branch protection and approvals that the project itself has configured, and its results are committed back through merge requests.